Ten of the tools in Claude's computer toolset, one desktop and a few hundred lines: that is the scope of the sample driver Anthropic ships to show the toolset's interface. Its README says plainly that it "is not production code." The driver talks to the desktop over VNC in raw RFB (the protocol that VNC uses) and is built as a subclass of the abstract computer toolset in the Anthropic SDK. In the Computer Toolset Quickstart, the file is `vnc_computer.py` for Python and `vnc-computer.ts` for TypeScript.